**anthropics/claude-agent-sdk-python**

The GitHub repository anthropics/claude-agent-sdk-python is the home of the Python Claude Agent SDK, at https://github.com/anthropics/claude-agent-sdk-python. Two parts of it matter to someone who has finished Anthropic's Agent SDK workshop and wants to build something real: the SDK's README and the `examples/` directory. The workshop puts these first among its three recommended starting points, ahead of the cookbook agents in anthropics/claude-cookbooks and the participant's own breakout agent from the workshop.